Having just registered a new desktop client app in Microsoft Entra so that a property-management team can use Outlook and Teams with Claude, Nneka stares at its API permissions page, unsure what to add.

The remote Microsoft 365 connector for Claude Desktop on 3P needs this client app, the public client that Claude Desktop signs in as, to hold a delegated permission on Anthropic's connector app. The permission is called `access_as_user`. Nneka adds it this way:

1. She opens **API permissions → Add a permission → APIs my organization uses**.
2. She searches for `Anthropic`, or pastes the connector app ID `07c030f6-5743-41b7-ba00-0a6e85f37c17`.
3. She selects **Delegated permissions → access_as_user**, then **Add permissions**.
4. She selects **Grant admin consent for {your organization}**.

FedRAMP and GovCloud deployments have a different connector app ID, which the Anthropic representative provides.